Cloud scheduled tasks are what Claude creates when someone asks for scheduled work in a Claude Code project (public beta), and they run as threads in that project. In a Team or Enterprise organization, these tasks skip their runs for as long as the **Project coordinator** setting at **Organization settings > Projects** is off.